**Q: We want timing numbers for three candidate Claude models by Friday, without touching production code. What's the minimum prep?**

For each candidate, apply that model's breaking changes first, either in a test runner or behind a flag. Moving between Claude models is a migration, and a benchmark is only representative when the candidate runs the way it would ship. Requests written for your current model don't guarantee that. The test runner or flag keeps those changes away from production traffic while you time them. You don't need three complete migrations: the full migration is only for the model you then move to. Once the candidates are prepared, compare them on your eval in seconds per completed task.